**Late-connecting servers on Microsoft Foundry**

Fatima administers Claude Code for a logistics company that reaches Claude through a Microsoft Foundry deployment hosted on Azure. A developer expected to see `WaitForMcpServers`, the tool Claude uses to wait for a still-connecting Model Context Protocol (MCP) server when tool search isn't in use. His session began by going through tool search instead, and he asks Fatima whether something is misconfigured.

This order is expected. On a Microsoft Foundry deployment hosted on Azure, Claude starts on the tool-search path rather than with `WaitForMcpServers`, because Claude Code discovers the deployment's server-side rejection only from the API. After Claude Code switches that deployment to upfront loading of tools, the tools from an MCP server that finishes connecting become available on Claude's next request.